**Q: I was planning my audio pipeline around 48000 Hz for raw audio from the Zoom Video SDK on Windows. Is that the rate the capture sample shows?**

A: No. For VSDK_getRawAudio, the samples guide in the Zoom plugin for Claude gives the sample rate as 32000 Hz and the channel count as 1 or 2. The sample captures raw PCM audio, both mixed (all participants) and separated per user. The mixed callback reads the buffer and its format like this:

```cpp
void onMixedAudioRawDataReceived(AudioRawData* data) override {
    char* buffer = data->GetBuffer();
    int length = data->GetBufferLen();
    int sampleRate = data->GetSampleRate();  // 32000 Hz
    int channels = data->GetChannelNum();     // 1 or 2
    // Process PCM audio...
}
```

`GetBuffer()` and `GetBufferLen()` supply the data and its length, while `GetSampleRate()` and `GetChannelNum()` describe the format.